A Windows developer named Aiko has a Claude Code mod that runs a slow packaging script as a foreground shell command. One afternoon she stops the turn while the script is running, leaves the session idle, and later finds that the script was ended at its timeout.

The mod ran the script through `$.tool.call`, the mods API method for calling a tool. In Claude Code v2.1.304 or later, a foreground Bash or PowerShell command from `$.tool.call` that was already running when the user stopped the turn, and that reaches its timeout before the user's next input, is stopped rather than moved to the background. The call resolves with `isError` set, and the output includes this line:

```text
Ended instead of moving to the background: plugins' input is held, by a Stop or by the host's limits.
```

Aiko's mod should run the command again after the user's next input, from a `turn.complete` hook.